**Will an incremental Claude Academy pull send me some kind of "removed" record?**

*I'm used to change feeds that flag deletions, so I was planning to handle those.*

No such notice arrives. When a member leaves your organization or deletes their Claude Academy data, the enrollment (their record in a course) leaves the list, and a query of the Admin API's enrollments endpoint filtered with `updated_at_gte` doesn't report it.

Removals aren't the only gap. The same filter might not return an enrollment when its member rejoins your organization, when an email address changes, or when a course title changes. A copy fed only by that filter can therefore hold stale rows. The endpoint is available to Claude Enterprise organizations, but not those with HIPAA readiness enabled.